**A web-fetch block that stopped covering published pages**

Amira leads a front-end team and had blocked web fetching in Claude Code's permission rules. That one rule also used to stop Claude from reading and updating the pages it publishes, and she relied on the side effect. After an upgrade, those reads and updates were no longer caught.

Claude Code 2.1.268 (September 10, 2026) changed plain `WebFetch` deny and ask rules so they no longer applied to reads and updates by the Artifact tool. A deny rule blocks an action, and an ask rule gates it behind a prompt.

To block or gate artifact reads and updates, Amira needs one of these rules:

```
Artifact
WebFetch(domain:claude.ai)
```

She adds either one as a deny rule to block the actions, or as an ask rule to be prompted first. A bare `WebFetch` rule no longer covers them.